**I enrolled in a Claude Academy course through my company's Claude organization. Exactly who there can look at it, and what do they get?**

Three groups have visibility into courses attributed to your organization: its owners, its admins, and members whose role includes the Analytics permission.

They can see the courses themselves, your email address or Claude account ID, and your status. They also see three dates: when you enrolled, when you finished, and when you earned a completion badge.

Some details are never shown to them. Your quiz scores, your quiz attempts, and the time you spent on a course all stay out of their view.